**We have a pile of workflow rules in Zoho CRM and I've lost track of them. What can Claude actually do with those through the connector?**

Workflow automation is one of the four capabilities named in the Zoho CRM connector's Claude marketplace listing. Claude can list your workflow rules and review the workflow configuration, which addresses losing track of what exists. It can also make changes: creating new rules, updating existing ones, and reordering their sequence. Managing task actions is part of the same capability. You make these requests in plain language, and each action is limited to what your Zoho CRM role and permissions allow.